**Q: Where do logs for Claude in Amazon Bedrock end up, and how long is it sensible to keep them?**

They go to two AWS services: Claude in Amazon Bedrock emits logs to both CloudWatch and CloudTrail. This applies to Claude served through the Messages API on the `bedrock-mantle` endpoint.

For retention, Anthropic recommends keeping activity logs on at least a 30-day rolling basis. Thirty days is the recommended minimum, so a longer window also satisfies it. The purpose is to let you understand usage patterns and investigate potential issues. If your current setup discards logs after a week, it falls short of that recommendation, and you should extend the window to 30 days or more.